"Pull metrics from analytics dashboards" is a Claude in Chrome use case on Claude Academy, tagged Product and listed at 10 minutes. It is about using Claude in Chrome to pull metrics out of analytics dashboards. The use cases page at academy.claude.com/use-cases shows it under the heading "More ways to use Claude".